Incognito chats don't block Claude's access to the user's profile information. Custom styles, personal preferences and similar profile details remain accessible to Claude within the chat. An incognito chat is a temporary conversation that isn't saved to chat history or to Claude's memory and doesn't use existing memory, but profile information is handled differently and stays available.